Mireille edits grant proposals in Word with the menus set to French. After asking Claude to add three items to a bulleted list, she wondered whether the add-in tells Anthropic which language her copy of Office uses.

Claude for M365 reports this on one metric. In Word, the metric that counts Claude's edits records, for an edit to a list, the language of Office's menus. For languages the add-in lists, the value is a two-letter code without a region. For anything else it is only `other` or `unknown`. The metric goes to Anthropic with the add-in's other metrics.

No other metric carries Office's language, and usage events, traces and logs sent to Anthropic leave it out. There is one indirect signal: the metric value saying what a Word error message matches can show that Word's messages are in English.